`result.Result.AsAny()` exposes the outcome of one request in a Claude Message Batches API batch when using the Anthropic Go SDK, where `result` comes from the batch's results stream. A type switch on it yields one of four types, covering succeeded, errored, canceled and expired requests. An expired request should be resubmitted.

```go
switch r := result.Result.AsAny().(type) {
case anthropic.MessageBatchSucceededResult:
    fmt.Println(result.CustomID, len(r.Message.Content), "blocks")
case anthropic.MessageBatchErroredResult:
    fmt.Println(result.CustomID, r.Error.Error.Type)
case anthropic.MessageBatchCanceledResult:
    fmt.Println(result.CustomID, "canceled")
case anthropic.MessageBatchExpiredResult:
    fmt.Println(result.CustomID, "expired - resubmit")
}
```